Notion would keep its same primitives around the page and the database, product manager Eric Liu said, but was going to build a lot more around version control and humans in the loop. He gave this outlook when Anthropic asked how Notion would change over the next six months as a result of its agent work, which includes External Agents, built on Claude Managed Agents.